Claude Fable 5's score on Frontier Code, Cognition's own coding benchmark, first drew suspicion from the team: "Is there a bug? This can't be true." At Cognition, a benchmark jump usually brings weeks of argument among engineers over whether the model is actually better in practice. With Claude Fable 5, the dogfooding, meaning Cognition's engineers using the model in their own work, agreed with the numbers. "It was kind of a shocker, honestly," said Silas Alberti, Cognition's SVP of Research.